`UNPACK_FOLDER_BLOCKED`, an import error code in Claude Desktop on third-party (3P), is fixed by an administrator on the user's device:

1. Have the user quit the app. Closing the window can leave it running.
2. Delete `import-bundles` from the application-data directory, whether folder, file, or link. For a link, delete only the link, not its target.
3. Have the user reopen the app and import the same export file, which recreates the folder.

The folder contains only unzipped copies, so the export files stay where they were saved. If the message returns, send the code and a diagnostic report to your Anthropic representative.